**How do I tell Archive Tunnel which tunnel to archive?**

*Do I pass the tunnel's display name, its domain, or something else when archiving an MCP tunnel with the Claude API?*

Pass its ID. The Archive Tunnel endpoint takes a single path parameter, `tunnel_id`, a string holding the ID of the tunnel in the form `tnl_...`. It goes directly into the URL in place of `{tunnel_id}`:

```
POST /v1/tunnels/{tunnel_id}/archive
```

In a shell script, that might be `https://api.anthropic.com/v1/tunnels/$TUNNEL_ID/archive`, with `TUNNEL_ID` set to your `tnl_...` value. Check the ID before sending, because archival is irreversible. The endpoint belongs to the Claude Tunnels API, which is in research preview and requires the `anthropic-beta: mcp-tunnels-2026-06-22` header.